"Where would I even see it if someone registered a new trusted certificate?" asked the engineer who connects a university's course catalog to Claude. He had been searching his proxy's logs for an answer.

On a Claude Enterprise MCP tunnel, which links Claude to MCP servers inside an organization's network, a newly added certificate authority (CA) is recorded in two places. The first is the tunnel's page in Organization settings > Tunnels, at https://claude.ai/admin-settings/tunnels. The second is the Compliance API, which shows it only if that API is turned on.

Both records reach the organization through Anthropic's content delivery network (CDN), so they share one delivery path. That is worth knowing, because a compromised CDN is among the threats that the tunnel's TLS session doesn't stop. Anthropic sends no email about a CA change, so he has to look at these records himself.